**How do I get deeper reasoning out of Sonnet 5.6 without a token budget?**

*I tried a thinking budget on Claude Sonnet 5.6 and it errored. What's the knob now, and where does it start?*

The knob is `output_config.effort` in the Messages API request. Claude Sonnet 5.6, Claude Opus 5.6 and Claude Opus 5.5 always think and return a 400 for a thinking budget, so effort is how you set thinking depth. All three default to `medium`. To go higher, set it yourself:

```json
"output_config": {"effort": "high"}
```

Claude Opus 5 differs, with a default of `high`. A request that never mentions effort therefore runs at `high` on Opus 5 and at `medium` on the three always-thinking models.